**Do I need to memorize a command to get Claude to raise an NCR, or can I just say what happened?**

You can say what happened. The ncr-writeup skill in Anthropic's Claude for Manufacturing plugin, which writes nonconformance reports (NCRs), is triggered by ordinary requests. Its description lists "write up this nonconformance," "we found bad parts," "raise an NCR," "the inspector rejected this lot," and "a customer is complaining about a part." A request to close a specific NCR by its reference also triggers it, and the listed example is "close NCR-2026-0141." This matches the plugin's README, which says you do not need to memorize anything: you describe what you need and the right skill picks it up.